Product counsel at an advertising agency is worried about a copywriting tool: its behavior might shift overnight, ownership of its slogans is unclear, and nobody knows who pays if one copies a competitor's. Three core terms in the vendor-ai-review skill of Anthropic's claude-for-legal repository (ai-governance-legal plugin) address these worries. For model changes, the review looks for any obligation to give notice of material changes to the model and whether version pinning is available. For output ownership and IP, it asks who owns AI-generated content, whether there is a license-back to the vendor on outputs, and whether there is any IP indemnity. For liability for outputs, it asks whether the vendor accepts liability if the AI produces harmful, incorrect or infringing outputs, and examines the cap structure and carve-outs. Each finding is compared with the team's own playbook positions.